An organization can have an allowlist of GitHub accounts for the Claude GitHub App. Switching that list on or off, or changing which accounts are on it, produces an entry in the Claude Compliance API's activity feed at `GET /v1/compliance/activities`. Whether the list is on once the change has been applied is always reported, in the required boolean `enabled`. The entry is a `GitHubAppLinkAllowlistUpdated` object, and its type is `github_app_link_allowlist_updated`.